When a bug calls for an investigation across many files in a large codebase, Anthropic's October 28, 2025 article "Fix software bugs faster with Claude" points to a tool designed to debug autonomously and to implement the fix as well. That tool is Claude Code, which runs from the command line. Unlike the no-setup Claude.ai web interface, it has prerequisites in the article's account: it must be installed with npm, and the developer needs the Claude API or a Claude subscription.